**Idiolect: a Claude plugin for writing in one person's voice**

Idiolect is a plugin listed in the Claude marketplace. Its stated purpose is short: "Make Claude write in your real writing voice." The listing sets this against the generic AI voice, and the plugin exists to replace that voice with the one a particular user actually has.

The method begins with a step called voice capture. A user supplies a few things that they have actually written, and from these Idiolect builds a portable profile of how that person writes. The capture is done once. The profile it produces is what later work draws on.

What follows the capture is described by the listing as a standing effect. After a voice has been captured, it says, every draft or rewrite that the Idiolect connector returns comes back sounding like the user. The claim covers two kinds of output, new drafts and rewrites, and it depends on the capture having happened first.

Idiolect also attaches a measurement to this output. Each draft or rewrite is scored on LUAR, a voice-fidelity metric, meaning a measure of how closely a piece of text matches the user's voice. The listing calls LUAR validated and gives the reason for scoring in its own words: "so the match is measured, not guessed."